A support engineer types terse requests into Claude Code, such as "fix 482", and wants a script to swap each one for the full ticket description before Claude reads it.

The natural place is a `UserPromptSubmit` hook, the handler Claude Code runs each turn when a prompt is submitted. It can't replace the prompt, though. Unlike `PreToolUse`, which can rewrite a tool's arguments, this event only injects `additionalContext` alongside what the user typed. The original words still reach Claude.

That is enough for his goal. The hook looks up the ticket and returns the details as context:

```json
{
  "hookSpecificOutput": {
    "hookEventName": "UserPromptSubmit",
    "additionalContext": "Ticket 482 reports that the export button times out."
  }
}
```

Claude then sees "fix 482" together with the description.